**One terminal command for Claude Opus 5.6, an extra step for older models**

From a terminal, a Bedrock request to Claude Opus 5.6 takes a region, an inference profile ID, a token limit and a message. Changing only the model ID to Claude Haiku 4.5 or Claude Opus 4.6 isn't enough: on Amazon Bedrock, models numbered 4.6 or lower lack support for API version `2026-10-21`, the one the CLI sends by default. They need `bedrock-2023-05-31` as `anthropic_version`, placed in a request body read from stdin. Claude Opus 5.6 has its own prerequisite, a data retention requirement. The command is `ant messages create`:

```bash
ANTHROPIC_BEDROCK_REGION=us-west-2 ant messages create --model global.anthropic.claude-opus-5-6 --max-tokens 1024 --message '{role: user, content: "Hello, world"}'
```